**I'm new to the Claude marketplace and came across something called SEO by Markifact. What is it for?**

SEO by Markifact is a plugin listed in the Claude marketplace, and its purpose is tracking search rankings, traffic and indexing from within Claude. The listing opens with the line "Track rankings, traffic and indexing in Claude." Behind the plugin is a component that the listing calls Markifact's SEO MCP. By the listing's description, that MCP pulls Google Search Console and Bing Webmaster reports, inspects indexing, submits sitemaps and URLs, and researches keywords, backlinks and competitors.